**Q: What's the outline of a history lesson plan from Anthropic's teacher skills?**

A social studies or history plan from the `k12-lesson-plan-creation` skill, in the anthropics/k12-teacher-skills repository, has seven sections arranged in teaching order:

1. At a glance
2. Compelling & supporting questions
3. Lesson goals & background for the teacher
4. Source set (2 sources)
5. Lesson sequence
6. Exit ticket
7. If you adapt this lesson

The plan covers a single lesson positioned within a larger unit. Claude is also told to keep both the overall timing and the timing of each part realistic, and not to overload the lesson.